**What the `claude-button-dark` rule overrides**

Added beside `claude-button` on the same element, `claude-button-dark` produces the dark Claude button for sign-in or Linked billing in Claude Platform OAuth, which is in beta and can change. Its rule sets new values for four CSS variables, which control the fill, the hover fill, the text and the border:

```css
.claude-button-dark {
  --claude-button-fill: #141413;
  --claude-button-fill-hover: #262624;
  --claude-button-text: #FAF9F5;
  --claude-button-border: #73726C;
}
```

The element then reads `class="claude-button claude-button-dark"`, with both classes present.